PR Steward, when it is on a pull request, can push its own fix for an Important finding (a bug that should be fixed before merging) raised by Code Review, Claude's managed review service for GitHub. Pull the branch before you begin your own fix for that reason. The normal fix path is to change the code and push. The next review of the pull request then resolves its earlier thread when it judges the issue fixed.